**I'm about to wrap a tool in srt for the first time and I'd like to know what to expect. What actually happens when it reaches for something it isn't allowed to touch?**

Three things happen when a process sandboxed by Anthropic Sandbox Runtime (srt) attempts to access a restricted resource. First, srt blocks the operation at the OS level and the process receives an `EPERM` error. Second, the violation is logged, through mechanisms that are specific to each platform. Third, the user is notified, and in Claude Code that notification triggers a permission prompt. The platforms differ in reporting: on macOS srt taps into the system sandbox violation log store, while on Linux bubblewrap provides no built-in violation reporting.